An accountant reviews clients' spreadsheets over screen share in her firm's custom Windows app, and she needs every column visible even when the app's viewing panel is a different shape from the client's monitor. The developer has to choose how the picture fits the window.

In the Zoom Video SDK for Windows, the second argument to `subscribeWithView` is the aspect. Passing `ZoomVideoSDKVideoAspect_Original` shows the full shared content, letterboxed if needed, meaning that bars fill the leftover space when the shapes differ. The Windows guide in the Zoom plugin for Claude uses this value in its Canvas API example, where the SDK draws the share into the app's window handle:

```cpp
ZoomVideoSDKErrors ret = shareCanvas->subscribeWithView(
    shareWindow_,
    ZoomVideoSDKVideoAspect_Original  // Show full content, letterbox if needed
);
```

In this call `shareWindow_` is the app's `HWND`, and `shareCanvas` comes from `pShareAction->getShareCanvas()`, where `pShareAction` is the share action from the callback.